# Decision guide: making `claude plugin eval` faster or cheaper

Each run of a Claude Code plugin eval, and each grader that asks a judge model for a verdict, is a real model call on your account. Pick the lever that matches your problem.

**The suite takes too long.** Raise `-j` or `--concurrency <n>`, which accepts 1 to 8 and defaults to 1. That many agent runs can execute at once, and results still appear in case order. All of them draw on your account's rate limit, so the gain is shorter wall-clock time, not throughput beyond that limit.

**You need an upper bound on spend.** Set `--max-cost-usd <usd>`; there is no ceiling otherwise. It limits the run's list-price cost estimate and does not cap plan usage. The check happens before each run starts, and runs already under way finish, so the total can overshoot by those runs. If any run never starts, the command exits 2 with partial results.

**You don't need to know what the plugin adds.** Pass `--ablation none` to run one arm only. The alternative, `with-without`, also runs each case without the plugin as a baseline. With no flag, the mode is decided per case.

**The suite runs on every change.** Give such quick suites only graders that call no judge model, for example a regex over the reply or a check that a tool was called.

**You chart scores over time.** Exclude result documents marked `partial: true` and runs with `skippedPaidGraders`.

A quick check combining these choices:

```bash
claude plugin eval . --ablation none -j 4 --max-cost-usd 5
```